**Live captions versus saved transcript segments in Zoom RTMS**

Showing captions during a meeting and keeping a transcript afterward call for different segments. Partial text goes to `updateLiveCaption(text)` for real-time display, while finished text is stored and may be sent for AI analysis, such as pulling out action items. The Zoom plugin's example for RTMS (Realtime Media Streams), in Anthropic's knowledge-work-plugins repository, reads four fields from Zoom's built-in transcript stream:

```javascript
const { text, speaker_id, timestamp, is_final } = message;
```

The speaker, text and timestamp are what get saved. The field that chooses between the two paths is `is_final`.